**Can Claude Cowork put together a quick summary of an account before I call them?**

I'm a new sales rep and I spend far too long digging around before first calls. Is there a way to have Claude do that legwork?

**Answer:** Yes. Account research is one of the sales use cases for Claude Cowork. The output is a one-page brief that answers two questions: what has changed at the account, and where your company fits. Claude builds it from three kinds of material: the history in your CRM, public signals such as recent news and filings, and your own notes. You can request the brief with a plain prompt, or use the /account-research skill, which comes with the Sales plugin and is already set up to combine those inputs on a single page.